A four-person product squad at a fitness app keeps stalling. Before anyone writes code, a question passes from the product manager to an analyst, then to a designer, then back again. Hannah, who leads the squad, wants her small group to move without waiting on so many other people.

Will Larson's on-demand webinar "How to Roadmap with Decisions Rather Than Dates," on claude.com, addresses this directly. Among the topics it lists is how to empower small teams by reducing handoffs with AI discovery. Larson is CTO at Imprint, and the topic sits inside his broader subject: leading an engineering organization whose roadmap is constrained by decisions rather than dates. Hannah can watch the recording at any time. The session is part of the Guest Lecture: Leadership in Engineering series, and the views in it are the speaker's own, not Anthropic's.